**Running a `.ps1` script when an MCP server asks for input**

A Windows user with a PowerShell script at `.claude/hooks/answer-project-key.ps1` wants Claude Code to run it whenever the MCP server `issue-tracker` requests user input. The script path doesn't go in `command`. That field names `powershell.exe`, and the path follows `-File` in `args`, after `-NoProfile` and `-ExecutionPolicy Bypass`:

```json
{"hooks": {"Elicitation": [{"matcher": "issue-tracker", "hooks": [{"type": "command", "command": "powershell.exe", "args": ["-NoProfile", "-ExecutionPolicy", "Bypass", "-File", "${CLAUDE_PROJECT_DIR}/.claude/hooks/answer-project-key.ps1"]}]}]}}
```

With the server's name as matcher, this entry is a command hook for the `Elicitation` event.